Running Claude Opus 5, Claude Sonnet 5.5 or Claude Haiku 5.5 at `xhigh` or `max` effort means giving up the thinking-off setting, because the Claude API returns a 400 error for that combination. Two request shapes avoid the error. One omits `thinking` altogether. The other names the mode explicitly:

```json
{
  "thinking": {"type": "adaptive"},
  "output_config": {"effort": "xhigh"}
}
```

Both shapes select the mode called adaptive thinking.